Before approving a new add-on for his developers, an engineering manager asks a simple question: what kinds of work is it meant for? His team tracks its tasks in Linear, and he wants to know whether linking that tracker to Claude would cover the weekly routine.

The Claude marketplace listing for the Linear connector names four uses. According to the listing, the connector is used to create and update issues, track progress, plan cycles and coordinate development tasks in Linear. All of this is done with natural language, and the listing describes the work as using Linear's "streamlined project management interface".

The stated aim is "faster, more efficient workflows". That phrase is the listing's own description of the goal, so the manager can compare the four uses with his team's routine and judge the fit himself.